**Where to place the targeted-edit instruction for Claude Fable 5.1**

The targeted-edit instruction goes at the end of either the system prompt or the first user message. It is meant for cases where Claude Fable 5.1 rewrites entire files to make small changes:

```text
The number of tokens used to edit files is best minimized, all else being equal. Therefore, when it will not affect the end result, try to surgically edit a file rather than rewrite the entire thing.
```

Once it is added, Claude Fable 5.1 handles small and medium changes the way Claude Fable 5 does.